`platforms::aws` and `platforms::google_cloud` are cloud platform clients in the Anthropic Rust SDK, and they are the only two cloud platform clients that carry the Claude Managed Agents methods. Managed Agents is a beta feature whose methods, such as `client.beta().agents()` and `client.beta().environments()`, sit under `client.beta()`. No other cloud platform client in the Rust SDK exposes them.